**Attributes of the `file.upload` span**

The Office agents `file.upload` span describes one uploaded file with five attributes:

- `file.upload.filename`: the original filename, which is user-generated content
- `file.upload.size_bytes`: the file size
- `file.upload.mime_type`: the MIME type
- `file.upload.file_id`: the Anthropic Files API identifier
- `file.upload.success`: a boolean

A custom OpenTelemetry collector receives this span only for users who sign in with a Claude.ai account, since file upload isn't available on Amazon Bedrock, Google Vertex AI or gateway deployments.